An hour after kicking off training, a freelance developer has a client asking how it is going, and he wants an answer from his notebook. A Claude finetuning job on Amazon Bedrock can be queried while it trains. The Claude Cookbook's August 2024 tutorial on finetuning Claude 3 Haiku uses `get_model_customization_job` in Python and reads the `status` field of the result:

```python
import boto3

job_name = "anthropic-finetuning-cookbook-training"
bedrock = boto3.client(service_name="bedrock")

status = bedrock.get_model_customization_job(jobIdentifier=job_name)["status"]
```

The `jobIdentifier` is the same name that was passed as `jobName` to `create_model_customization_job` when the job was launched, so the developer swaps in his own job's name. The call is made on the `boto3` `bedrock` client, whereas the tutorial uses the separate `bedrock-runtime` client for invoking the finished model.